Tom, a design QA specialist at a large company, wants Claude to compare this sprint's screens with the team's design system. He looks for the Design plugin and cannot find it, because his admin manages plugins and has not made it available yet. He is about to file a ticket and postpone the review until next sprint.

He does not need to wait. For a design system drift review in Claude Cowork, where Claude flags the places screens and pull requests depart from the system, the Design plugin is optional. Tom skips the plugin step and uses the review prompt, which works without it:

```
Review the shipped screens and open PRs in this folder against our design system. For each one, list every place it drifts from our tokens, components, spacing, or interaction patterns, rate the severity, and suggest the system-compliant fix. Skip anything that already matches.
```